The List Workspaces For Service Account endpoint of the Claude API (beta, `GET /v1/organizations/service_accounts/{service_account_id}/workspaces`) requires an OAuth access token with the `org:admin` scope. There are two ways to obtain such a token. One is to log in with the `ant` command:

```bash
ant auth login --scope org:admin
```

The other is a workload identity federation (WIF) rule. Admin API keys are not accepted by this endpoint, so they cannot stand in for the OAuth token.